**I assumed tool input from the Claude API is always valid JSON. Since enabling `eager_input_streaming`, my parser occasionally throws. Is that a bug?**

It is expected behavior. The `eager_input_streaming` field turns on fine-grained tool streaming, where the Claude API neither buffers nor validates a tool's input before sending it. Your client may therefore end up with partial or invalid JSON. Collect the `partial_json` fragments into one string, parse when the content block closes, and guard that parse. In Python, with `fragments` as the list of strings you collected:

```python
import json

input_json = "".join(fragments)
try:
    tool_input = json.loads(input_json)
except json.JSONDecodeError:
    tool_input = None  # unparseable input; handle separately
```

With standard buffered streaming, by contrast, the API validates each parameter value before streaming it back.